**Q: We allow-list by SHA-1 thumbprint, and our PCs have mixed versions of the Claude Science desktop app. Which values go on the list?**

A: Keep both of these thumbprints until every PC runs version 0.1.61 or later of the Claude Science desktop app for Windows:

- From version 0.1.61: `60C2D9C51F09822FFF4F194DE9EEDB67451292D1` (valid until October 28, 2027)
- Through version 0.1.60: `0D7581D2C51C59DF686C3000C70BF543F9F6C6CB`

Where your security software supports it, allow the publisher, Anthropic, PBC, rather than exact certificates, because a renewed certificate has a new thumbprint. These values are for the standalone app, which has closed. Access ended on December 16, 2026 (January 8, 2027 for Enterprise), and Claude Science is now in Claude.